A kindergarten teacher receives a phonics lesson with no worksheet and wonders if something is missing. Down the hall, a civics teacher gets both a handout and a packet of readings.

Both packages can be complete under the `k12-lesson-plan-creation` skill in Anthropic's anthropics/k12-teacher-skills repository. Its `lesson.json` file includes at minimum two teacher documents. One is `lesson_plan`, which follows the section structure of the subject file. The other is `observation_template`, which holds how-to-use guidance, look-fors, misconceptions, a `fill_table` (a grid to write in) for notes on students, and the exit-ticket sort. A `student_materials` document is included only when students hold a printed page. A K-2 phonics or oral lesson may therefore have none, while a source-heavy lesson may have `student_materials` plus a separate `source_packet`.